**Troubleshooting: some tool results are never cleared by `clear_tool_uses_20250919`**

*Symptom.* Tool result clearing, a beta context editing strategy on the Claude API, is enabled, yet tool-related tokens remain in the prompt.

*Cause 1: the call was an async tool call.* With async tools, an application can answer a tool call with `status: "running"`. The `clear_tool_uses_20250919` strategy never clears a call answered that way. It also leaves every result of that call in place, even after the call has ended. The strategy ignores such a call when counting for its `keep` setting and when counting for a `trigger` expressed in `tool_uses`. The tokens stay in the prompt, and this is expected behavior.

*Cause 2: the remaining tokens are tool inputs.* By default the strategy removes results only. The calls, with their tool use parameters, stay. Setting `clear_tool_inputs` to `true` clears both results and calls.

*Cause 3: the results are recent.* Clearing proceeds in chronological order from the oldest result. Newer results can therefore still be present while older ones show placeholder text, which the API inserts so that Claude can tell a result was removed.

*Cause 4: the threshold has not been crossed.* Nothing is cleared until the conversation context grows beyond the configured threshold.

*Cause 5: you are inspecting your own copy of the history.* The API edits the context before the prompt reaches Claude, while the application keeps the full, unmodified conversation.